François Chollet, who invented Keras, and Mike Knoop, who co-founded Zapier, both worked on developing AI reasoning capabilities with an applied AI lab that was building a system able to generate back-end systems for workflow automation. The lab afterward turned its attention to CodeWords, a chat-based automation product for non-technical users. That company is Agemo.